**Q: Hi! First time publishing an MCP server. The CLI said it succeeded, but I'd love to double-check from the outside. Can I look my server up somehow?**

Yes. Query the MCP Registry API, which lets you search published servers. Call the `/v0.1/servers` endpoint and put your server's name in the `search` query parameter:

```bash
curl "https://registry.modelcontextprotocol.io/v0.1/servers?search=io.github.my-username/weather"
```

Swap `io.github.my-username/weather` for the `name` value in your own `server.json`, the metadata file that you published with `mcp-publisher publish`. If publishing went through, your server's metadata shows up in the JSON search results. The MCP Registry is currently in preview, so breaking changes or data resets are possible before general availability.